# How to Download Code Artifact Content with the Claude Compliance API

The Claude Compliance API exposes Code Artifacts under the path `/v1/compliance/apps/code/artifacts`. An Artifact has current content and also has versions, and each is fetched from its own endpoint.

**Step 1: List the Artifacts.** The List Code Artifacts endpoint returns the Artifacts owned by organizations under the parent organization.

```
GET /v1/compliance/apps/code/artifacts
```

**Step 2: Choose current content or a specific version.** To get an Artifact as it stands now, request its `/content` path:

```
GET /v1/compliance/apps/code/artifacts/{artifact_id}/content
```

To get one particular version, supply both the Artifact identifier and the version identifier:

```
GET /v1/compliance/apps/code/artifacts/{artifact_id}/versions/{version_id}
```

**Step 3: Ask for a ZIP when a version has several files.** On the version endpoint, `multi_file_format=zip` causes a version containing more than one file to come back as a ZIP archive of those files. Two Artifact types are excluded from this behavior: Claude Docs, whose `artifact_type` is `claude_docs`, and Claude Sheets, whose `artifact_type` is `claude_sheets`. Their versions are not returned as ZIP archives by this option.

**Step 4: Read the body as a stream.** Both download endpoints place the content directly in the response body and send it in chunks. Neither one sends a `Content-Length` header, so client code cannot learn the size from that header and should read the chunks until the stream ends.